To fetch the text of an artifact version through the Claude API's Compliance API, send a GET request to a path that starts with `/v1/compliance/apps/artifacts/`, continues with the artifact version's ID, and ends with `/content`. With the placeholder written in, the route looks like this:

```
GET /v1/compliance/apps/artifacts/{artifact_version_id}/content
```

Anthropic names this endpoint Download artifact content. For the version ID `claude_artifact_version_abc123`, the path becomes `/v1/compliance/apps/artifacts/claude_artifact_version_abc123/content`.